Aisha needs staff of a newly absorbed water bureau, whose email addresses use a different domain, to reach her agency's Claude for Government tenant. The domains Anthropic registered for the agency during onboarding are already verified, but this one isn't among them.

As tenant administrator, she adds it on the Identity and access page:

1. Enter the domain in the **Claim a domain** field and click **Claim**.
2. Publish the DNS TXT record that appears on that domain.
3. When the record is live, click **Verify now**. The domain then becomes active.

One check comes before all this. An administrator should verify the domain of their own email address first, or they can lose access. If Aisha's agency doesn't own the domain her address uses, she should contact her Anthropic representative before verifying any domain.